**Q: How do I write the call tree in an html-plan page? I can't work out what the symbols on the left are for.**

The html-plan plugin, in Anthropic's claude-plugins-community repository, has a `doc-calls` block that shows what changes as call trees, one call per line. The character in column 0 is the mark: `+` is a new call, `-` a removed one, `~` a changed entrypoint, and `?` a proposed call, which is drawn dashed. A space marks a row that is only context. An entrypoint's text starts at column 2 whether it is marked or not, and each deeper level adds 2 spaces.

```html
<doc-calls title="Scheduling">
<script type="text/plain">
~ <Composer/>              @ web/src/composer/Composer.tsx:41
-   legacyQueue(message)   @ web/src/composer/queue.ts:30
?   trackScheduled()       @ web/src/metrics.ts:14
    saveDraft()            @ web/src/drafts.ts:22
</script>
</doc-calls>
```